**Fetching a flagged-message case from the shell**

To see, from a terminal, the record of messages that Anthropic flagged and sent to an organization for review, set `CASE_ID` to the `rvc_...` ID and `ANTHROPIC_API_KEY` to an Admin API key scoped with `read:compliance_review_cases`, then run:

```bash
curl https://api.anthropic.com/v1/compliance/review/cases/$CASE_ID \
    -H 'anthropic-version: 2026-10-21' \
    -H "Authorization: Bearer $ANTHROPIC_API_KEY"
```

The key travels in the `Authorization` header, and the `anthropic-version` header is set to `2026-10-21`. The operation behind this URL is the Claude API's beta Get Review Case endpoint.